Claude Tag support in the Anthropic CLI (`ant`) began with version 2.3.0 (2026-10-23), which added Claude Tag endpoints for Claude Enterprise organizations. Version 2.9.0 (2026-11-10) added `reply_mode` to Claude Tag Slack channel settings. Version 2.10.0 (2026-11-16) added Update Bundle, which set a Claude Tag Bundle's instructions. That release also returned instructions on Bundle and let the CLI fill Claude Tag bundle and target IDs from output.